On call for a coaching platform, Ben gets word that Zoom video sessions are failing. He has only a terminal and wants to know quickly whether the server side is answering properly.

The UI Toolkit runbook in the partner-built Zoom plugin from anthropics/knowledge-work-plugins supplies two copy/paste validation commands:

```bash
# 1) Verify token endpoint responds with JSON
curl -sS -i "$UI_TOOLKIT_BASE_URL/api/token"

# 2) Verify app route is reachable
curl -sS -i "$UI_TOOLKIT_BASE_URL"
```

With `UI_TOOLKIT_BASE_URL` pointing at the app that hosts the Zoom UI Toolkit, the expected results are valid JSON from the token endpoint and valid HTML from the app route. If the first command returns HTML instead of JSON, the runbook's advice is to re-check route mapping or the proxy.